**A second-opinion model that is no longer accepted**

A coding agent for game mods asks another model for guidance when a bug gets hard. It does this with the advisor tool, which is in beta, and names Claude Opus 4.8 as the advisor, the model that supplies the advice. After the main model changed to Claude Sonnet 5.6, those requests returned a 400 error.

Claude Sonnet 5.6 accepts only these advisors:

* Claude Mythos 5.2, Claude Mythos 5.1, Claude Mythos 5
* Claude Fable 5.2, Claude Fable 5.1, Claude Fable 5
* Claude Opus 5.6, Claude Opus 5.5, Claude Opus 5
* Claude Sonnet 5.6 itself

Claude Opus 4.8 isn't on the list, and neither is Claude Sonnet 5.5. Any advisor outside it causes the 400 error. The developer fixes the agent by replacing Claude Opus 4.8 with a listed model, such as Claude Opus 5.6.